An image URL can stay identical between two Claude API requests while the bytes it points to change, and a capture can leave out part of a request. In either case an edit that matters to preserved thinking, the match between a replayed `thinking` block and its original conversation, may go unseen locally. The opposite error also occurs, with a harmless change reported as a break although the API tolerates it. These are the two limits of a client-side diff, and the API's response has neither.